A neuroscientist needs 400 recording files renamed in `/data/mouse-ephys`, and nothing else on the lab's Linux machine should be touched. The machine is connected to Claude Science with remote control, the one-command HTTPS connection, so Claude reads her data folders without changing them by default.

Switching **File access** to **Read and write** would affect every chat on that machine, which is more than she needs. The narrower option covers one folder in one chat. She asks Claude to change the files, tells it to ask for only that folder, and then allows it. The permission lasts for the rest of that chat.

Code can then change and delete files in that folder with no undo, or leave a file that later runs as her outside the sandbox. For riskier folders, such as one that holds programs, Claude explains the risk and asks again.